**`client.organization().external_keys()` in the Anthropic Rust SDK**

`client.organization().external_keys()` offers six methods for an organization's external keys in the Anthropic Rust SDK, each with its own params struct and awaited return type.

| Method | Endpoint | Returns |
| --- | --- | --- |
| `create(ExternalKeyCreateParams)` | `POST /v1/organizations/external_keys` | `ExternalKey` |
| `retrieve(ExternalKeyRetrieveParams)` | `GET /v1/organizations/external_keys/{external_key_id}` | `ExternalKey` |
| `update(ExternalKeyUpdateParams)` | `POST /v1/organizations/external_keys/{external_key_id}` | `ExternalKey` |
| `list(ExternalKeyListParams)` | `GET /v1/organizations/external_keys` | `Page<ExternalKey>` |
| `delete(ExternalKeyDeleteParams)` | `DELETE /v1/organizations/external_keys/{external_key_id}` | `ExternalKeyDeleteResponse` |
| `validate(ExternalKeyValidateParams)` | `POST /v1/organizations/external_keys/{external_key_id}/validate` | `ExternalKeyValidateResponse` |